A developer tells Noor, the cluster administrator, that every sandbox object on their GKE cluster has been rewritten in the new format, and asks whether Kubernetes will tidy up the rest.

It never does so by itself. Each of the four Agent Sandbox resource types behind Claude Managed Agents sandboxes records the versions its objects have been stored as. While a type records `v1alpha1`, GKE 1.37.2-gke.1325000 cannot update it, and the cluster refuses every new sandbox. Noor runs this cluster-wide change once, as administrator:

```sh
for type in sandboxes.agents.x-k8s.io sandboxclaims.extensions.agents.x-k8s.io sandboxtemplates.extensions.agents.x-k8s.io sandboxwarmpools.extensions.agents.x-k8s.io; do
  kubectl patch crd "$type" --subresource=status --type=merge -p '{"status":{"storedVersions":["v1beta1"]}}'
done
```

Kubernetes accepts it without checking how objects are stored. She first confirms that the empty patch (`--type=merge -p '{}'`) ended in `patched (no change)` for every object and that any refused patch was fixed.